**`stop_details.category` and its SDK spellings**

`stop_details.category` is the Claude API response field that names the category of a refusal, if the refusal has one. It accompanies `stop_reason: "refusal"`, which is set when a safety classifier stops Claude Opus 5.6. The refusal arrives as a normal response. Some SDK languages spell the field differently:

| Language | Field |
| --- | --- |
| Java, PHP | `stopDetails.category` |
| C#, Go | `StopDetails.Category` |

Not every refusal carries a category, so code should allow for its absence.